Whether a Claude Code session running the ralph-loop plugin may end normally depends first on one file. With no `.claude/ralph-loop.local.md` present, there is no active loop, and the test `[[ ! -f "$RALPH_STATE_FILE" ]]` leads straight to `exit 0`, letting the session stop. When the file is present, the hook goes on to decide whether to block the exit and continue looping. The script responsible for holding the session open in this way is the plugin's `hooks/stop-hook.sh`.